An advisor who meets most clients by video plans to share her screen and scroll through her notes. She doesn't want a line such as "I found this in your records" appearing from an author the client has never met.

The `/pre-meeting` skill in Anthropic's Claude for Financial Advisors plugin instructs that Claude never appear in the prep document in the first person, as "I", "me" or "my". The document is written in the advisor's voice or in none, because other people may read it without the surrounding conversation and the advisor may screen-share parts of it. The rule covers the whole file, talking points included, and holds even for a document that never reaches the client. Claude's closing chat message isn't part of the document, so the rule doesn't cover it.